**New rules or tools halfway through a session**

*When a user moves from planning to deployment, I rebuild `system` and add a tool to `tools`. Those aren't messages, so history stays intact on Claude Fable 5.1, doesn't it?*

It doesn't. The Claude API's prefix check passes a thinking block only while everything before it is unchanged, and that includes the system prompt and the tool list along with earlier messages. Changing the system prompt mid-session fails that check and also invalidates the prompt cache from the changed point onward. Keep `system` and `tools` as they were when the session began. When instructions or tools need to change, send a mid-conversation system message, a system message placed in the conversation itself, instead of rewriting those parameters.